# One name, two directions: request inputs and response fields in the Claude Admin API

The Claude Admin API manages an Anthropic organization under `/v1/organizations/*`. In two places it has used the same name for something a caller sends and something a caller reads back: `group_type` for rate limits and `workspace_id` for API keys. API version `2026-10-21`, which newer SDK and `ant` CLI releases send by default, treats the two directions differently.

**What is sent stays the same.** The `group_type` query parameter works as before, and so does the `workspace_id` filter on the API key list. A call such as `client.beta.organization.rate_limits.list(group_type=...)` in the Python SDK needs no edit to its arguments.

**What comes back has moved.** Rate limit responses no longer have a top-level `group_type`. The value sits at `group.type` when listing organization limits, listing workspace limits and setting a workspace's limits. API keys returned by list, retrieve and update have `scope` where `workspace_id` used to be.

The API key change goes beyond naming. Version `2023-06-01` gave `workspace_id: null` to a key in the Default Workspace and also to an all-workspaces key. On `2026-10-21`, `scope.workspace_id` holds the actual ID of the key's workspace, and that includes the Default Workspace. Logic built around `null` has to be rethought.

Two practical results follow. A blanket search-and-replace of either name is wrong, because it would rewrite request inputs that are still valid. A successful response also proves nothing about compatibility: the old fields are left out with no error, so only code that reads the new fields gets the values.